**Status summaries only: picking a display value for Claude Opus 5.6**

Some products want users to follow what an agent is doing between tool calls while leaving its reasoning off the screen. Claude Opus 5.6 supports that split in beta: each progress update (longer text between tool calls) comes back as a summary, and reasoning isn't shown. The Messages API setting is `"display": "updates"` inside the `thinking` parameter, and the request must include the beta header `thinking-display-updates-2026-08-18`.